# Image and document errors in the Claude Messages API

A request to the Claude Messages API can carry images and documents as content blocks. Three error codes cover the ways those blocks can fail. All three arrive with HTTP status 400, and all three use `paths` to list the images or blocks at fault.

**Size.** The code `image_dimensions_too_large` concerns pixel dimensions. It is returned when the longest side of at least one image is over the image size limit. The caller scales every image in `paths` until neither side exceeds `max_side_length_pixels`, or removes the image, and then retries.

**Retrieval.** The code `media_download_failed` concerns files given by URL. One or more images or documents could not be downloaded, and a second attempt with the same request is not expected to help. For each block in `paths` there are three remedies to choose from before retrying: correct the URL, send the content another way, or remove the block.

**Content.** The code `media_processing_failed` concerns what is inside the file. It has three causes: the content is corrupt, it is not the kind of file that the block takes, or it cannot be rendered. Each block in `paths` has to be replaced or removed before the retry.

The last code has a condition attached to token counting, the operation at `POST /v1/messages/count_tokens`. Token counting stops at the first PDF that fails and then lists only that block, so the list it returns may not show other bad files in the same request.